**Why a Claude Team plan's API credit pool ran out earlier than last month**

An application that lived within a Team plan's pooled Claude API credits may one day fail before the cycle ends, with requests returning:

```text
Your credit balance is too low to access the Anthropic API. Please go to Plans & Billing to upgrade or purchase credits.
```

That message means the Claude Console organization's balance is exhausted. Either the supply fell short of what the team expected, or spending rose.

**Supply: removed seats.** A seat taken off a Team plan stays on it until the plan renews, so the effect is delayed. A team that dropped a Premium seat ($100 USD) weeks ago may see the smaller credit only after renewal.

**Supply: new seats not yet counted.** A seat added partway through a billing month first contributes to the next month's credit. A new engineer can begin sending requests from the shared balance before the seat adds anything to it.

**Supply: the cap.** The pool never exceeds $500 USD. A team with five Premium seats is already at the limit, and a sixth seat adds no API credit.

**Demand: model and frequency.** These two factors account for most of an application's monthly cost. A switch to another model or a job scheduled more often will change spend even when the pool is the same size. The Cost page at `platform.claude.com/spending/cost` tracks that spend, and comparing it with the amount under **Promotional credits** on the Billing page shows which side moved.